A coworker sent Lena, a QA tester, some code that draws chat bubbles in the Claude Desktop app's Code tab. She wants to try it for an afternoon and back out easily.

The code is a message-style mod for Claude Code, a plugin that calls `$.theme.set` with a `style` object. It needs Claude Code v2.1.329 or later in the Code tab. To try it, Lena:

1. Saves `hooks/register.js` (the code), `.claude-plugin/plugin.json` (the manifest), and `hooks/hooks.json` (which points to the code) in a directory such as `~/.claude/skills/bubbles/`.
2. Turns off any other mod that calls `$.theme.set`, because each call replaces the whole theme.
3. Starts a new local session in the Code tab and sends a message.

To take the style off, she moves the directory out of `~/.claude/skills/` and starts a new session.